Eight steps lie between a bare machine and a private MCP server that Claude can call through an Anthropic MCP tunnel. They begin with a preflight check and tunnel creation, continue with certificate generation and CA registration, then cover the upstream server and the proxy config plus Compose file. Starting and verifying the stack comes seventh, and calling the server from Claude comes last. This sequence is what `/create-docker-mcp-tunnel`, from the mcp-tunnels plugin, runs.